To get Claude's help with a prospect, Lena has been copying opportunity history out of Salesforce and pasting paragraphs from proposals kept in Google Drive. She manages regional sales for a packaging firm, and the copying takes longer than reading the result.

Connectors in Claude Cowork replace that workaround. A connector lets Claude work directly with one of the user's systems. For account research, which produces a one-page brief on an account, Lena adds a connector for each tool she wants Claude to use: one for Salesforce and one for Google Drive. She controls permissions and access. With both connected, she can name Salesforce as a source in her prompt, next to public material such as recent news and the company's 10-K filing, instead of pasting records by hand. An Apollo connector is an optional addition.